Slack voice clip support was added to Claude in Slack under the Claude Tag entries of the Claude Code 2.1.300 changelog. Claude handles a voice clip by reading Slack's transcript of it. This comes with a condition: Claude reads the transcript when Slack has one for that clip.